**Q: The service I need has no connector. Could Claude Science just read my API key from a file on my lab machine?**

It can, if you accept the risk, but it isn't recommended. When a service has no connector, Claude Science (beta) can use an API key from a file on your own compute, such as a lab machine, server, or cluster you connected. Claude asks you first, then tells you how to save the key.

The danger is that any code able to read the file, including a malicious package, could send your key to any site it can reach. If you go ahead, use a key with limited access that you can revoke, and never paste the key into the chat.